**Q:** I heard that fixing N+1 queries always gives you a 100x speedup. True?

**A:** No, that overstates it. An N+1 problem occurs when code makes database calls inside a loop. Anthropic's article "Optimize code performance quickly" (October 6, 2025) says that eliminating N+1 queries can reduce response times from seconds to milliseconds, often a 10-100x improvement. So 100x is the top of a range that is often seen, not a guarantee. The article frames the whole question of expected gains with a condition: how much you improve depends on your starting point. It names eager loading and batch queries as the solutions that Claude Code implements for N+1 problems.